**Artifacts in Claude: what they are and when Claude makes one**

Some of what Claude produces belongs in the chat, and some is meant to be handed to another person. The second kind becomes an artifact, a piece of work Claude makes that you would put in front of someone. Designs, decks, documents, code snippets, single-page websites, images, diagrams, flowcharts, dashboards, and small interactive tools can all be artifacts. Each one opens in a window of its own next to the conversation, where you can edit it, return to it later, and share it.

Claude creates an artifact when the content meets four criteria. It is significant and self-contained, which typically means more than 15 lines. It makes sense without extra context from the conversation. You are likely to edit it, iterate on it, or reuse it outside the chat. You are also likely to refer back to it or use it later.

An artifact can begin from a template, which is a starting point for work you will share. There are three ways to use one: ask for it in any chat, select "Output" in the message box and choose a template, or pick one in the Artifacts tab. Everything you make is saved to Artifacts at claude.ai/artifacts, where you can view it all in one place, organize it, and start something new from a template.

The available actions depend on the app. Claude on the web and Claude Desktop can create, edit, and share artifacts and start from templates. Claude Code can publish session output as an artifact or make designs and docs. On Claude for iOS and Claude for Android, you can ask for a design, deck, or doc, view it in the Artifacts tab, and edit it, but changing sharing settings requires the web or Desktop.